**Q: Displaying someone else's screen share in the Zoom Video SDK for Web. Which event, which calls?**

The event is `active-share-change`, which fires when someone starts or stops screen sharing and carries `state` and `userId`. Following the Zoom plugin's event-handling guide, a `state` of `'Active'` means you call `stream.attachShareView(userId)`, append the returned element to a share container and show the share view. For any other `state`, you call `stream.detachShareView(userId)` and hide the share view. Both calls are awaited, so the handler is `async`:

```javascript
client.on('active-share-change', async (payload) => {
  const { state, userId } = payload;
  if (state === 'Active') {
    const element = await stream.attachShareView(userId);
    document.getElementById('share-container').appendChild(element);
    showShareView();
  } else {
    await stream.detachShareView(userId);
    hideShareView();
  }
});
```